Claude Science runs in Claude, so its chats and files are stored under the same data policies as the rest of a user's Claude account. On Team and Enterprise plans, Anthropic says that by default it doesn't use inputs or outputs to train its models. On Free, Pro, Max and Ultra plans, users can view their settings at Settings > Privacy.